`routings` and `operation_actuals` are two quoting tabs in the consolidated dataset of the claude-for-manufacturing plugin. `routings` has one row per part, revision and operation and joins on part. `operation_actuals` has one row per production work order and operation and joins on production work order and part. The `quote-build` skill derives machine hours from them before it ever opens a model. A current-revision routing or a trustworthy set of actuals makes the design step a cross-check rather than the basis of the quote.